Choosing how to move Claude Enterprise members onto custom roles comes down to one question: is the organization already assigning roles through mapped identity provider groups? If so, it can migrate with that setting. If not, it should leave the setting off while setting up role-based permissions, because switching it on before every member is in a mapped group can cut members off from the organization. The setting is called group mappings, and organizations without it migrate using the bulk assignment tool.